**What am I giving up if I leave `version` off agent updates in Claude Managed Agents, and who should be doing that?**

You give up conflict detection. In Claude Managed Agents (beta), an update without `version` applies whatever version the agent is at. When two concurrent updates set the same field or the same `metadata` key, the later value is kept and neither caller sees an error. A request can still fail with a 429 error when too many writes reach the agent at once. That trade suits a declarative apply loop that owns the agent, for example a CI job that syncs checked-in agent definitions. For interactive callers, the recommended default is to send `version`, so a stale edit returns a 409.